`anthropic_service_account` is a resource in the Anthropic Terraform provider, which is published under the source address `anthropics/anthropic` and is in public beta. The resource manages a service account, defined as a named non-human identity within the caller's Anthropic organization. Because the provider is beta pre-release software, Anthropic notes that breaking changes may require updates to a configuration as development continues.